**A short test when you cannot judge a package**

Three questions settle an uncertain install. Is the source code available for you to read? Can you tell who publishes the package? Have you fixed the install to one exact version? If the code is unreadable or the publisher unidentifiable, leave the server uninstalled, and if both checks pass, pin the version as you install. This is the safe default for provenance when adding a local Model Context Protocol (MCP) server and you are in doubt about how far to trust it.